**Classic and Granular scope formats in Zoom**

Classic scopes, Zoom's legacy scope type for existing apps, follow the format `resource:level`. Granular scopes, the fine-grained type for new apps, follow `service:action:data_claim:access`. Both formats are stated in the `zoom-oauth` skill of the partner-built Zoom plugin in Anthropic's knowledge-work-plugins repository, which gives this Granular example:

```
meeting:read:list_meetings:admin
```

The skill's complete comparison of the two types is in `concepts/scopes-architecture.md`.